# Worked Example: Adding Host Start to a Zoom Meeting SDK App

A developer has a React Native app built on the Zoom Meeting SDK wrapper and wants a user to be able to start a meeting as its host. The Zoom plugin in Anthropic's knowledge-work-plugins repository on GitHub (directory `partner-built/zoom-plugin`) documents the auth model that applies.

**Which tokens exist?** The plugin lists two token types for the wrapper. One is `jwtToken`, an argument of `initSDK`. The other is `zoomAccessToken`, an argument of `startMeeting`.

**Which of them does a host need?** Both are used. The host start flow is written in the plugin as:

```
initSDK(jwtToken)
startMeeting(zoomAccessToken=ZAK, meetingNumber)
```

The developer first initializes the SDK with a Meeting SDK JWT, the token for SDK authorization. Next comes `startMeeting`, which takes the meeting number and a ZAK token, the token for host start, in the `zoomAccessToken` parameter.

**What carries over from a participant feature?** If the app already lets participants join meetings, the `initSDK(jwtToken)` step is common to both flows. The ZAK token is the new element, since it appears only in the host flow.

**How should the JWT be managed?** The plugin's guidance is to keep the Meeting SDK JWT short-lived and to rotate it aggressively. The developer therefore plans for the value passed as `jwtToken` to have a brief lifetime and to be replaced often, instead of treating it as a fixed, long-lasting credential.